A help desk tool at an architecture firm archives finished work, and one Claude project will not go away. Its owner has a thread hooked up to her laptop, and the developer needs to write a ticket telling her what to do.

In the Claude Compliance API, `DELETE /v1/compliance/apps/projects/{project_id}` on a project in the new projects experience returns a 409 ("has sessions attached to it that this API cannot delete") in this situation. The owner can clear it in one of three ways: disconnect the computer from the thread in Claude, resolve the thread, or delete the thread. The tool then sends the delete again.

In most cases the owner can delete the project in Claude instead, though that delete can also leave some sessions. If neither route works, contact your Anthropic representative and include the `request-id` response header.